**`thinking-binding-controls-2026-08-01` and the resend recovery**

`thinking-binding-controls-2026-08-01` is the beta under which a Claude API request may set `thinking.block_binding.prefix_mismatch_behavior`. After the 400 "The block is bound to a different conversation" (history edited since a `thinking` block was produced, for example on Claude Opus 5.6), the request can be resent with both parts:

```
anthropic-beta: thinking-binding-controls-2026-08-01
thinking.block_binding.prefix_mismatch_behavior: "drop_block"
```

This is the alternative to stripping `thinking` blocks. The header is required: if it is missing, the field triggers its own 400, ending `block_binding: Extra inputs are not permitted`.